Animations in a Zoom immersive layout, such as a podcast, talk show or game show arrangement built with the Zoom Apps SDK Layers API, come up in the Zoom plugin's performance tips for immersive mode. Immersive mode gives the app control of the entire meeting video area. For animating within it, the plugin's example from anthropics/knowledge-work-plugins says to use `requestAnimationFrame`.